Whether a commit snapshot exists for a given date decides which TRES Finance report can show balances on that date. With no commit, Asset Balances - Archives (`ARCHIVED_BALANCES`) has nothing to return, because it draws on real commit snapshots; its use is retrieving exactly what was collected back then. Reconstruction avoids that dependency and works for any past date, which is how Asset Balances with Time Capsule (`HISTORICAL_BALANCE`) operates. For most users Time Capsule is the better pick, according to tres-report-advisor, a skill in the TRES Finance plugin for Claude Code.